Google Play subscriptions to Claude Pro, Max, or Ultra have their own process when the user upgrades in place to the Team plan. Anthropic asks Google Play to cancel the subscription and to refund the unused time. Those refunds usually take one to two weeks. The user should check Google Play afterward and cancel the plan there if it is still active.